Halfway through a product launch, the whole marketing agency loses access to Claude at once. The agency's operations lead, who is the organization's Owner, bought the plan without going through a sales team and wants everyone working again today.

The agency is on a self-serve Claude Enterprise plan, where all usage draws from one shared credit balance. Usage stops for the entire organization when that balance reaches zero. It also stops when a spend limit, a cap set for the organization or for one user, is reached, even if credits remain. Both fixes are in Organization settings > Usage: purchase additional credits if the balance is empty, or raise the spend limit if the cap was hit. Owners, Primary Owners, and custom roles with the Billing permission set to "Can manage" can do this.